**Q: Where does Claude fit in a deal practice?**

For transactional practices, Anthropic's guide "Claude for the legal industry" says Claude can compress diligence cycles and improve coverage. It lists five areas: M&A diligence document review and summary memos, pitch book preparation and competitive analysis, comparable transaction analysis, drafting of CIMs (confidential information memoranda) and offering documents, and closing checklist tracking. The guide notes that transactional practices spend the majority of their time on documents that follow standard formats and on partner-led review. These use cases are offered as illustrative, not as a complete list.